A small-business owner knows things about a job candidate that never appear on a resume. The owner may trust a particular reference, can judge crew fit, and saw how the interview went. Presenting a ranking as a decision takes that judgment away and puts responsibility where it does not belong, according to the hiring-screener skill in Anthropic's small-business plugin (GitHub repository anthropics/knowledge-work-plugins). For that reason the skill directs Claude to order candidates by the scoring rubric, attach the evidence behind every score, and stop short of naming who should be hired. Its gotchas file lists the mistake as "deciding the hire".